"Hallucination" covers two kinds of faulty output from a language model: text that is factually incorrect, and text that is inconsistent with the context the model was given. The phenomenon is not limited to weaker systems, since even the most advanced language models, Claude among them, can sometimes generate such text. For developers the cost is trust, because a hallucination can undermine the reliability of an AI-driven solution built on the model.